**`storage_not_attachable`** is returned by the Claude Admin API when a customer-owned Amazon S3 bucket can't be attached to a workspace for Enterprise Frontier Safeguards (EFS, in beta). Either the bucket isn't activated, or `external_storage_id` doesn't name External Storage (Anthropic's record of your bucket) in your organization. Activate the bucket or correct the ID, then resend the request. When the error's `message` gives some other reason, contact your Anthropic account team. Activation in the Python SDK looks like this:

```python
import anthropic

client = anthropic.Anthropic()

storage = client.beta.organization.external_storage.activate(
    "estrg_01SDCCSbTxrXDpWc1phhtcfK"
)
```